**An allowed host still refuses Claude Tag's sandbox command**

Sometimes a command that Claude runs in the Claude Tag sandbox can't reach a host even though that host is already allowed for the Slack channel. The bundles that apply to the channel are the place to investigate, since one of them may hold an entry that refuses the request. Its menu offers **Edit** and **Remove**, and it is listed under **What's in it** on the bundle's page with a **Blocked** badge. Such an entry is called a blocked domain.